**`"multiagent": null` clears the whole block**

Passing `"multiagent": null` in an agent update clears the agent's entire `multiagent` block in Claude Managed Agents (beta). That block is the configuration for handing work to other agents. Each SDK writes the null in its own way:

| SDK | Form |
| --- | --- |
| Python | `multiagent=None` |
| TypeScript | `multiagent: null` |
| Ruby | `multiagent: nil` |
| Java | `.multiagent(Optional.empty())` |
| C# | `Multiagent = null` |
| Rust | `.multiagent(Nullable::Null)` |

In Python, with an SDK `client` and an existing `agent`:

```python
client.beta.agents.update(agent.id, multiagent=None)
```